Sofia maintains a bot that edits documentation files for an open-source project. She bumped the date in her file-editing tool's version string from January to April 2025, left the rest of the definition alone, and wonders whether anything else has to change.

Something does. In Claude's beta Messages API, the text editor tool's `name` is tied to its version. `text_editor_20250124` pairs with `"str_replace_editor"`. The later versions `text_editor_20250429` and `text_editor_20250728` both pair with `"str_replace_based_edit_tool"`. Her original JSON definition was:

```json
{"type": "text_editor_20250124", "name": "str_replace_editor"}
```

After the upgrade, both fields need new values:

```json
{"type": "text_editor_20250429", "name": "str_replace_based_edit_tool"}
```

If Sofia later moves from `text_editor_20250429` to `text_editor_20250728`, the name stays as it is and only `type` gets a different string. Keeping `"str_replace_editor"` is correct only while she remains on a version that uses it, such as `text_editor_20250124`.